**Q: Suppose I set up one of the platform clients in the Anthropic C# SDK badly and it can't figure out my region or credentials. What gets thrown? Is there some special configuration exception I should look for?**

Expect a plain `AnthropicException`. The SDK uses the base type itself, with an actionable message, for client-side configuration problems. A platform client that can't resolve a region, a workspace or credentials is the typical case, so read the exception's message to see what needs fixing.

Feature-specific subclasses exist where a family of failures deserves its own type. `WorkloadIdentityException` is one example. Because such types derive from `AnthropicException`, catching the base type covers both the plain configuration errors and these subclasses.